**A retry loop that gets nowhere**

Overnight, Wei's provisioning service at an insurance broker resent the same invitation dozens of times. Each reply said that a check on one of the requested access groups could not be finished, and his code treated that as a temporary glitch.

The service calls the Claude API's Create Invite endpoint, `POST /v1/organizations/invites`, with `rbac_group_ids` for a Claude Enterprise organization. The reply has HTTP status 400, and `error.details.error_code` is `rbac_group_owner_access_unconfirmed`.

This code means that the API could not finish checking whether an RBAC (role-based access control) group in the request grants owner access, so it made no change. Retrying the same request will not help. The change has to be made in the organization's admin settings in Claude.

Wei excludes this code from his retry logic and routes it to an administrator who can make the change there.